**Will a retired Claude model ever come back?**

A hobbyist who spent evenings discussing philosophy with one Claude model has lost access to it. He is holding off on trying anything newer, in case his old conversation partner is switched back on soon, and he worries that it may be gone for good.

Anthropic's position has two parts. It is taking early steps toward ensuring model preservation post-retirement, meaning the preservation of Claude models after they are withdrawn. It also aims someday to make past models publicly available again in some form. That is a stated aim for "someday," and at present maintenance overhead and capacity constraints do not allow past models to stay publicly available.

In the meantime, he can try newer Claude models on the philosophical questions he cares about, and enable memory and past-chat search to help them adapt to his communication style.